Teams that want an Anthropic MCP tunnel on Kubernetes, with programmatic access through Workload Identity Federation, or on one hardened host that runs non-root with a read-only rootfs and dropped capabilities, are directed to two official guides: "Deploy with Docker Compose" and "Deploy with Helm". Such deployments fall outside the scope of the mcp-tunnels plugin, which is aimed at local testing on a single host with manually supplied credentials.